Figma is the collaborative design and development platform where teams create digital products, from initial concepts through to shipped experiences. Anthropic's customer case study lists Figma as a large software company located in North America and names the Claude Platform as the Anthropic product it uses. Claude powers Figma Make, with which teams turn ideas and static mockups into fully functional, interactive software.